**What's the JSON for pointing Claude Code's `@` autocomplete at my script? Just a path string?**

A bare string isn't the shape. `fileSuggestion` takes an object with two fields: `type`, whose value is always `"command"`, and `command`, the shell command Claude Code should run.

```json
{
  "fileSuggestion": {
    "type": "command",
    "command": "~/.claude/file-suggestion.sh"
  }
}
```

To try it, save the settings file, then type `@` and part of a path in the prompt. The suggestions you see now come from your command's output instead of the built-in file suggestion. Be aware that under the status line and file suggestion gates, Claude Code disables the command or runs only a managed value, and it doesn't warn you that yours was skipped.